**Which algorithm is used when none is given**

Ed25519 is what a publisher gets when logging in to the MCP Registry (in preview) through a domain without naming an algorithm. That holds for both domain-based methods: DNS, where the proof record lives in a TXT record, and HTTP, where it lives in the `mcp-registry-auth` file. The default does not adapt to the published key, so it still has to agree with the record's `k=` field. The setting is the `--algorithm` flag on `mcp-publisher login dns` and `mcp-publisher login http`, which falls back to `ed25519`.